A second-year student at a housing clinic needs an eviction answer and isn't sure how the heading at the top, with the court and party names, should look in her county. That heading is the caption, and the `/legal-clinic:draft` skill in Anthropic's claude-for-legal repository handles it by jurisdiction. The skill tells Claude to format the caption by the state and local court rules for the jurisdiction set in the clinic's CLAUDE.md configuration file. If local rules were ingested at cold-start, Claude uses them. If they weren't, Claude uses the state default and adds this flag:

```
[VERIFY CAPTION: local rules not loaded — confirm format against [Court]'s current rules]
```

Caption format can differ even between courts in the same state, so if she sees the flag she checks the format against her court's current rules.